**`sesrsc_01ABC...`: what this kind of value identifies**

A value such as `sesrsc_01ABC...` is the `id` of a resource on a Claude Managed Agents (beta) session, for instance a mounted GitHub repository. The C# and Go SDKs name the field `ID`. Updates to a resource, like rotating its authorization token, refer to the resource by this value. It comes back when the session is created, and it can also be read through `GET /v1/sessions/{session_id}/resources`.